**How do I switch the Compliance API on or off for my organization through the Claude API?**

Call the Update Compliance Settings endpoint, `POST /v1/organizations/compliance_settings`. It updates your organization's Compliance Settings, and it is the call that turns the Compliance API on or off. The request body has a `state` parameter that holds the state you want. Send `enabled` to turn the Compliance API on, or `disabled` to turn it off:

```json
{
  "state": {
    "type": "enabled"
  }
}
```

A request to disable can be refused with a 400 error if your organization has a feature that requires the Compliance API.